**I noticed both `service_accounts.workspaces` and `workspaces.service_accounts` in the Anthropic Python SDK. Surely they're aliases with the same methods?**

They aren't identical. The SDK exposes a service account's workspace membership from two sides, and both use the `ServiceAccountWorkspaceMember` type, but their method sets differ. `client.organization.service_accounts.workspaces` starts from the service account and has `list`, `add` and `remove`. `client.organization.workspaces.service_accounts` starts from the workspace and has `retrieve`, `update`, `list`, `add` and `remove`. Only the workspace side can fetch or change a single membership:

```python
# client is an Anthropic Python SDK client
member = client.organization.workspaces.service_accounts.retrieve(
    service_account_id, workspace_id=workspace_id
)
```

The `remove` results differ too: `WorkspaceRemoveResponse` on the service account side and `ServiceAccountRemoveResponse` on the workspace side.